**Q: Anything to add to `Cargo.toml` before writing the polling loop for Claude's Message Batches API in Rust?**

Yes, Tokio's `time` feature. Run this in your project:

```
cargo add tokio --features time
```

A Message Batch can take up to 24 hours, so a Rust program using the Anthropic SDK checks its status repeatedly and waits between checks. That wait uses `tokio::time::sleep`, which needs the `time` feature. With it enabled, the loop can pause for a minute before each `retrieve` call:

```rust
while batch.processing_status != MessageBatchProcessingStatus::Ended {
    tokio::time::sleep(std::time::Duration::from_secs(60)).await;
    batch = batches.retrieve(&batch.id).await?;
}
```

In this loop, `batches` is the handle from `client.messages().batches()`, and `batch` is the mutable value first returned by `batches.create(requests).await?`.